**Helm install of MCP Tunnels finished. Where's my tunnel's hostname?**

It is in a Kubernetes Secret. When you deploy MCP Tunnels (private beta) with the Helm chart, the chart's setup Job provisions the tunnel and writes the tunnel domain to the `mcp-tunnel` Secret under the key `tunnel-domain`. With the release installed in the `mcp-tunnel` namespace, this command reads and decodes it:

```shell
kubectl get secret mcp-tunnel -n mcp-tunnel \
  -o jsonpath='{.data.tunnel-domain}' | base64 -d
```

Keep the value handy, since you need the tunnel domain to configure your MCP servers in Claude once the tunnel is up and running.